Real figures reach Claude's file-generating Skills as part of the prompt, so the Claude Cookbook's financial applications notebook (October 15, 2025) prepares them beforehand. It pulls revenue per quarter out of a pandas DataFrame named `financial_statements`, and elsewhere computes year-over-year growth. The results are then written into the prompt text, which is a Python f-string. Below is a version reduced to one quarter.

```python
revenue_by_quarter = {
    "Q1 2024": financial_statements[financial_statements["Category"] == "Revenue"][
        "Q1_2024"
    ].values[0],
}

financial_dashboard_prompt = f"""
- Revenue: {", ".join([f"Q{i + 1}: ${v / 1000000:.1f}M" for i, v in enumerate(revenue_by_quarter.values())])}
"""
```